Traffic from another bot in Slack, or from a different Claude session, can land in a Claude Tag session when it is not a person's turn. The Compliance API, whose session endpoints are limited to Claude Enterprise, returns most of these as `user` messages with extra detail about the way each one got there. The sender is included only where it was recorded. That detail sits in the message's `delivery` object.